The operations manager of a guided tour company is willing to let Claude change records in the firm's quinbook ticketing system, but he first wants to know when a change takes effect and whether anyone is asked beforehand. The listing for the Quinbook plugin in the Claude marketplace addresses both points. Its write tools, the ones that modify data, cover three areas: the cart, the order lifecycle and contacts. These tools execute immediately, so a call takes effect when it is made. The listing places the confirmation step in the skills bundled with the Quinbook plugin, which "require confirming with the user first." For the manager, this means the check happens ahead of the tool call, under the bundled skills, and the change to a cart, order or contact goes through at once when the write tool runs.